**Q: I've used seaborn for years, and I seem to remember that the colorblind-safe palette recommended in Anthropic's Data Analyst plugin is just seaborn's own "colorblind" one. Have I got that right?**

Yes. In its accessibility guidance on color blindness, the plugin's data-visualization skill recommends `sns.color_palette("colorblind")` as the colorblind-friendly palette. The `sns` prefix is the alias under which the skill's setup code imports seaborn, so the call looks like this:

```python
import seaborn as sns

sns.color_palette("colorblind")
```

Choosing that palette does not cover everything the skill asks of Claude. It also says never to rely on color alone to distinguish data series, so the chart should add pattern fills, different line styles (solid, dashed, dotted), or direct labels.